**`isolation: worktree` for Claude Code subagents**

`isolation: worktree` is a frontmatter setting that makes a Claude Code subagent run in an isolated worktree. It is especially powerful for large batched changes. This agent definition, stored in `.claude/agents/worktree-worker.md`, sets it alongside the agent's name and model:

```
# .claude/agents/worktree-worker.md
---
name: worktree-worker
model: haiku
isolation: worktree
---
```